**Q: My streaming handler counts `fallback` events to measure how often Claude Fable 5 falls back to Opus 4.8. That catches them all, right?**

It undercounts. With server-side fallback (beta header `server-side-fallback-2026-06-01`, Claude API or Claude Platform on AWS), a stream served directly by the fallback model never emits a fallback event. The in-stream `content_block_start` event with a `{"type": "fallback"}` block only marks a switch inside the stream. For a definitive answer per turn, read `usage.iterations` on the final message. In the Anthropic Python SDK, with `stream` opened by `client.beta.messages.stream(...)`:

```python
final = stream.get_final_message()
iters = getattr(final.usage, "iterations", None) or []
fell_back = any(
    (i.get("type") if isinstance(i, dict) else getattr(i, "type", None))
    == "fallback_message"
    for i in iters
)
```

It is the same check used for non-streaming responses, and it holds in every case.